Three product teams at a used-car marketplace share one organization on Claude Platform on AWS, and each posts its own change notes in a chat channel. An engineer tired of scrolling through them wants a single organization-wide audit log that a script can fetch.

The Activity Feed of the Compliance API is that log, and it includes access transparency events. A script reads it with `GET /v1/compliance/activities`, which the IAM action `aws-external-anthropic:ListComplianceActivities` authorizes. The action is account-scoped, so the policy uses `Resource: "*"`; a workspace ARN has no effect. Managed policies with the `List*` wildcard already include it.

Permission alone does not make the call work. The route returns an error until the Compliance API has been set up for the organization, so the engineer completes that setup before running the script.